**Q: If a claude-for-manufacturing downtime record shows up without `safety_flagged`, I figure the report can read that as false and move on. Is that how it works?**

No. The boolean `safety_flagged` is required in the downtime record contract and has no default. When it is absent, the `daily-production-report` skill blocks: it treats the missing flag as unknown, says so, and never reads it as false.

The companion field `safety_reason`, which explains which safety trigger applies or that none was shown, is handled more gently in one case. On a version 2 record (the contract is at version 3), an absent `safety_reason` only degrades the output. The report shows the flag and says that no reason was recorded.